The versioned extensions framework in MCP 2026-07-28 is the structure under which MCP Apps and Tasks now ship in the Model Context Protocol (MCP). It offers developers a formal path for adding capabilities such as interactive UIs and long-running work, and these additions do not require changes to the core protocol. Anthropic presented it on July 28, 2026 under the heading of standardized extensions.